**Should the client and model name be set up inside my ticket classification function or outside it? And which request parameters does Anthropic's example send?**

Anthropic's Python ticket routing example defines both once, outside the function: the client from `anthropic.Anthropic()` and a `DEFAULT_MODEL` constant pointing at Claude Haiku 5.5. The function itself builds the prompt and makes the Messages API call.

```python
client = anthropic.Anthropic()
DEFAULT_MODEL = "claude-haiku-5-5"

# inside the classification function
message = client.messages.create(
    model=DEFAULT_MODEL,
    max_tokens=2048,
    output_config={"effort": "low"},
    messages=[{"role": "user", "content": classification_prompt}],
)
```

The request sets `max_tokens` to 2048, asks for `low` effort through `output_config`, and carries one `user` message whose content is `classification_prompt`, the string that contains the instructions and the ticket. At `low` effort, Claude Haiku 5.5 handles simple, high-volume requests such as classification.